A property manager's Rust service drafts tenant notices with Claude. The developer was handed an API key that isn't scoped to one workspace, along with a workspace ID beginning `wrkspc_`, and needs somewhere to put that ID.

Anthropic's Rust SDK (in beta) gives two places. The first is per request, which has to be repeated on each request's params:

```rust
let params = params.workspace_id("wrkspc_...");
let message = client.messages().create(&params).await?;
```

The second is once, as a default header on the client:

```rust
let client = anthropic::ClientBuilder::from_env()
    .default_header("anthropic-workspace-id", id)
    .build()?;
```

Since every notice belongs to the same workspace, the client-level header means less repetition here. It comes with one exception: the Admin API refuses `anthropic-workspace-id`, so a client carrying that default shouldn't be used for Admin API calls.